**Q: I've shipped plenty of CRUD services. Did Datadog build Temper because Claude Code is bad at writing ordinary CRUD apps?**

No. Sesh Nalla, Datadog's VP of engineering, said Claude Code can build a CRUD (create, read, update, delete) app in TypeScript or Python very well. His objection is to the structure of such apps: "in normal CRUD apps, the control logic is spread across routes, database constraints, service code, background jobs, and documentation." An app like that may have good tests and coverage, he said, but its operational mode, which generally takes the form of a state machine, stays implicit in the codebase. Temper, Datadog's kernel that verifies and deploys agent-written specifications, makes that state machine explicit.